For cURL users of Claude Platform on AWS, `x-amz-security-token` accompanies temporary AWS credentials, such as those from IAM roles, SSO or STS, and is required only with them. A request made with long-term IAM user credentials should omit the header. Code built on the SDK clients, which are in beta, has no such choice to make, because the clients handle the header automatically according to the credential source.